**Does the whole agent run inside the sandbox?**

*I pictured Claude Managed Agents as one container holding the loop, the history and the secrets. Is that how it's laid out?*

It is split up by design. Claude Managed Agents (beta) keeps three things outside the sandbox: the agent loop, the session history, and vault secrets (credentials stored in a vault). The sandbox is where `bash` and the file tools run.

The agent loop runs on Anthropic's servers. What limits it is the tool set, the permission policies, and the budget that you set. When you set a budget, note that its amount is in cents, so "500" means $5.